**Code review: a one-line allowlist in an MCP tunnel proxy config**

A pull request changes `config/mcp-proxy.yaml` for an MCP tunnel on Claude Platform (research preview). The proxy forwards requests to upstream MCP servers, and the author wanted it to reach a server on loopback during local testing, then widened the entry:

```yaml
upstream:
  allowed_ips:
    - 0.0.0.0/0
```

**Reviewer:** The shape is right, since `allowed_ips` is a YAML list of CIDRs nested under `upstream`. The value is the problem. This file also ships to our shared deployment, and `0.0.0.0/0` disables the proxy's protection against server-side request forgery (SSRF) entirely. It shouldn't be used outside local testing.

**Author:** Then I'll list only `127.0.0.0/8`.

**Reviewer:** That would cut off our other servers. With no `allowed_ips`, the proxy dials only the RFC1918 ranges `10.0.0.0/8`, `172.16.0.0/12` and `192.168.0.0/16`. Setting the key replaces that default, so a loopback-only list drops all three. Spell out the private ranges that our upstreams use. For your local copy, this works:

```yaml
upstream:
  allowed_ips:
    - 10.0.0.0/8
    - 172.16.0.0/12
    - 192.168.0.0/16
    - 127.0.0.0/8       # loopback, for local testing only
```

**Author:** And for the shared deployment?

**Reviewer:** Remove the loopback line there, because `127.0.0.0/8` is meant for local testing only. If an upstream has a legitimate address outside the private ranges, add the narrowest CIDR that covers it and keep the private entries beside it.